**Q: Claude Opus 4.5, Messages API, Python. Multiple-choice question, want just the letter back. How?**

Claude Opus 4.5 accepts a prefill, meaning a final `assistant` message that you write and Claude continues. Stop the prefill immediately before the spot where the letter belongs, so the letter is the first thing written, and cap the output at one token:

```python
message = anthropic.Anthropic().messages.create(
    model="claude-opus-4-5-20251101",
    max_tokens=1,
    messages=[
        {
            "role": "user",
            "content": "What is Latin for ant? (A) Apoidea, (B) Rhopalocera, (C) Formicidae",
        },
        {"role": "assistant", "content": "The answer is ("},
    ],
)
print(message)
```

Expect `stop_reason: "max_tokens"`, since the response is ended after a single token. A longer answer needs a higher `max_tokens`. Note that Claude Opus 4.5 is deprecated on Anthropic-operated platforms, and its recommended replacement doesn't accept a prefill.